The plan output for a public library system's new Terraform configuration carries a warning that settings will be cleared, with no hint of what they currently hold. Branch librarians configured Claude in Slack months ago, and the developer has no record of their choices.

She should not apply yet. For Claude Tag (beta, Claude Enterprise organizations only), the first apply of `anthropic_beta_claude_tag_slack_workspace` always clears the settings left out. The first apply of `anthropic_beta_claude_tag_slack_channel` does so if the channel is already set up, as the branches' channels are. The affected settings are `enabled`, `instructions`, `model`, `environment_id` and `guest_policy`, and a cleared value can't be recovered.

Because the plan warns without listing stored values, the way to see and keep them is to import the channel or workspace first. Adding `ignore_changes` is no substitute, since it has no effect on the first apply.